In a school library app, a Claude agent can search the catalog and waive late fees through two functions in the app's backend. The developer keeps a hard-coded list of function names that need a librarian's sign-off and would like that rule to live with each tool's definition.

Claude Managed Agents supports this directly. A custom tool, which your application executes, takes its own `permission_policy` field, placed beside `input_schema`. The values are `always_allow`, `always_ask` and `auto`, and `always_allow` is the default when the field is left out. The fee tool can use `always_ask`:

```json
{
  "type": "custom",
  "name": "waive_fee",
  "description": "Remove a late fee from a borrower's account.",
  "input_schema": {
    "type": "object",
    "properties": { "fee_id": { "type": "string" } },
    "required": ["fee_id"]
  },
  "permission_policy": { "type": "always_ask" }
}
```

The client then checks `evaluated_permission` on each `agent.custom_tool_use` event.